**Did Scribd go straight to Claude, or did it shop around first? I'm curious what tipped the decision.**

It looked elsewhere first. Scribd, Inc. initially explored other options for generating document metadata, open source alternatives among them, and ultimately chose Claude for its combination of quality, cost-effectiveness and scalability. John Strenio, a Data Scientist on Scribd's Applied Research team, said in Anthropic's case study that "Claude was the right mix of everything." He reported that it was competitive in Scribd's experiments. From a data scientist's perspective, he added, one of the big factors was "the ability to perform a large volume of inference in a very short amount of time," inference being the running of the model to produce output.